**Q: A colleague said the MongoDB Atlas plugin for Claude handles streaming pipelines too, and has dedicated tools for them. Is that accurate?**

Your colleague is right. "Build streaming pipelines" is one of the key features in the plugin's Claude marketplace listing. The plugin works with Atlas Stream Processing, where it can create, monitor and manage three kinds of objects: workspaces, connections and processors. Four listed tools carry the streams prefix:

- `atlas-streams-build`
- `atlas-streams-discover`
- `atlas-streams-manage`
- `atlas-streams-teardown`